The message ``'{model}' does not support the `fallbacks` parameter.`` is a 400 `invalid_request_error` from the Claude API's server-side fallback beta, which retries refused requests on another model. It means that the request listed fallback models for a model that has none, and Claude Haiku 5.5 is one such model. Take `fallbacks` out of the request and handle the retry in client code.